`description` is where the Python and TypeScript SDK helpers for Claude's JSON outputs relocate keywords that aren't part of JSON Schema, such as a custom `x-order`. That cleanup doesn't extend to strict tools (`strict: true`) or to raw schemas. Both keep the nonstandard keywords, most of which return a 400 error from structured outputs, so remove them yourself in those cases. Some schema rules differ on Claude 5.5 and earlier models.